**HTTP 400 from an activate request, without `error_code`**

HTTP 400 with no `error.details.error_code` is the Admin API's response when Anthropic refuses one of three details of an Amazon S3 bucket during activation: the AWS account ID, the bucket name, or the region. Activation is the request that asks Anthropic to check an External Storage (its record of your bucket) for Enterprise Frontier Safeguards, which is in beta. Since there is no code to look up, read the error's `message`, which says what to do.